"Can I just delete the old mark and redo it this afternoon?" asks a developer at a podcast-editing company. One studio was marked as eligible back when the company had only the zero data retention (ZDR) terms, and the developer wants it moved over quickly.

Not yet. Moving such a customer to Enterprise Frontier Safeguards (EFS) on Claude Platform starts with two steps that come before any change to the mark:

1. Finish setting up the organization, including the EFS terms.
2. Have the Anthropic account team confirm that this particular customer can be marked for EFS.

The developer has to wait for the account team's answer. The steps that follow, which include moving or pausing the studio's ZDR requests and removing the mark, end that customer's ZDR.